**Won't closing the Anthropic Java client let in-flight async requests wrap up by themselves? My test teardown closes it right away.**

Don't count on that. If an Anthropic Java SDK client is closed while async calls are still running, a call can fail with `RejectedExecutionException`. Keep the futures that your test creates and wait for them before teardown closes the client:

```java
AnthropicClientAsync client = AnthropicOkHttpClientAsync.fromEnv();

MessageCreateParams params = MessageCreateParams.builder()
    .maxTokens(1024L)
    .addUserMessage("Hello, Claude")
    .model(Model.CLAUDE_OPUS_5_6)
    .build();

CompletableFuture<Message> message = client.messages().create(params);
message.join();
// The call has finished, so the client can now be closed.
```

Production code needs the same order: finish the async calls first, then close the client.